The Claude Code panel in VS Code waits for Claude Code's sign-in check as of version 2.1.336. The result depends on how the user is authenticated. With an API key, the sign-in screen no longer shows first. For a user who is signed out, the chat view shows until the check answers.